**Client features of Anthropic Java SDK 2.3.0**

Anthropic Java SDK 2.3.0 (2025-08-05) added a retryable exception and HTTPS config options. It allowed env to be configured via system properties, allowed additional multipart body props to be set, and ensured compatibility with ProGuard. It also added `{QueryParams,Headers}#put(String, JsonValue)`, a shorthand that stands for two methods:

```
QueryParams#put(String, JsonValue)
Headers#put(String, JsonValue)
```